Property descriptions for a real-estate site are written two ways: one at a time when an agent clicks a button, and in a large overnight job for newly imported listings. A separate call measures each prompt's size before it goes out. The developer has cleaned up the button's code for Claude API version `2026-10-21` and wonders whether the work is finished.

It isn't, because the Messages API breaking changes in `2026-10-21` reach three places. They cover requests to `POST /v1/messages`, they cover token counting, and they cover each request inside a Message Batch created with `2026-10-21`. The size check and the overnight job therefore need the same review as the button. The changes to check for are `document` blocks placed directly in `assistant` messages, non-empty `citations` on `text` blocks in `user` messages, and the removed `temperature`, `top_p`, and `top_k` parameters.